**Q: I check sales, ad results and reviews in a pile of different dashboards. Does Claude's Small Business plugin have something that sums up growth in one place?**

Use `growth-pulse`. This skill in the Small Business plugin produces a single page on growth, covering sales by channel, marketing results, customer reviews and three actions for this week. By default it reads from Gmail, HubSpot, Intuit Mailchimp, Intuit QuickBooks, PayPal, Shopify, Slack, Square, Stripe and TikTok Ads. If you use other tools, you can point the skill at them when customizing the plugin. The `/marketing-monday` skill also runs `growth-pulse`, together with `review-reputation`.